**Refactoring tips for Claude Code**

Claude Code's refactoring tips consist of three habits. Do the refactoring in small, testable increments. When backward compatibility is needed, request explicitly that the changes maintain it. Also ask Claude to explain the benefits of the modern approach it proposes, for example after it suggests moving a file like `utils.js` to modern JavaScript features.